On Friday afternoon a choir administrator clears out old conversations in claude.ai. By Monday, the developer's rehearsal-materials page has three dead links: an uploaded seating plan, a schedule that Claude's tools generated, and an artifact. The conversation that held all three still shows up in his listing.

This is normal behavior for the Claude Compliance API. A user's deletion of a chat in claude.ai usually takes the attached files, tool-generated files and artifacts with it, although there are some exceptions where content remains. The chat itself stays listed, with `deleted_at` populated and no message content. The IDs of the deleted content return 404 with type `not_found_error`, for example:

```text
Artifact version not found: 'claude_artifact_version_01KmNpQrSt3UvWxYz5AbCdEfG'
```

A listed chat therefore says nothing about whether its files survive. The page should check the chat's `deleted_at` before linking to them.